`adspirer-social-ads-tools` is a skill in the Adspirer Social Ads plugin for Claude that discovers and calls Meta and TikTok advertising tools through the Adspirer Social Ads connection. The plugin's listing says to use it before tool calls, for three purposes: checking schemas, choosing between read and write operations, and handling errors.